Amara teaches a weekend programming class, and her handout tells students to press Esc in Claude Code's settings screen to back out of changes. It also tells them to watch for a line about setup problems under the logo at launch. Students on a newer version report that neither instruction matches what they see.

Both differences come from Claude Code 2.1.183. That release changed the toggle behavior of `/config`: Enter and Space both change the selected setting, and Esc now saves and closes instead of reverting. A student who changes a setting and then presses Esc keeps the change. The release also removed the startup "setup issues" line under the logo. To see configuration issues, Amara's students should run `/doctor` or use `--debug`, and her handout needs updating on both points.